Counting the tool calls seen at an AI security server can give a lower number than Claude actually produced. Inference hooks (Claude Enterprise only) might omit some calls, and a response made up entirely of omitted calls triggers no request about tool calls. Calls that originate in code Claude runs with the code execution tool are handled apart from the response's own calls: they reach the server ahead of running, in tool call frames of their own.